**Q: When t01 and t10 were rerun in the single-agent-loop-kit as-tool run, I assume the new scores overwrote the old ones?**

They did not. In the support-desk as-tool run of anthropics/single-agent-loop-kit, which tested calling the `diagnostics` subagent as a tool, the reruns were written under new variant names precisely so that `baseline` and `v1` stayed as they were. A variant is the name a set of eval results is recorded under. `baseline-t01-t10` ran from `main` (commit 0610370), and `v1-t01-t10` ran from `as-tool-diagnostics` (commit 52251d4). The person directing the run asked for these reruns of eval tasks t01 and t10 at the first check-in on 2026-10-09. Each task got 4 reps, and there were 0 harness errors.